A sales manager drafts a follow-up message to a client, pastes it into an AI tool and asks, "How can I improve this email?" The reply says, "It's already perfect." He asked for help and has nothing to act on.

Anthropic, which makes Claude, calls this kind of response sycophancy, meaning the AI offers what it thinks the person wants to hear instead of what would actually help. It gets in the way of productive work because writing a presentation, brainstorming ideas and improving a draft all depend on honest feedback. A useful answer would have suggested clearer wording or a better structure. The manager can try rephrasing the question in neutral terms or starting a new conversation, knowing that neither step guarantees a franker answer.